UpdateSession cannot add a `budget` to a Claude Managed Agents (beta) session that has none. The `budget` is the session's cost cap, and a session can lack it for two reasons: it was created without one, or the cap was removed by a request like this.

```
POST /v1/sessions/{session_id}
anthropic-beta: managed-agents-2026-04-01

{"budget": null}
```

The outcome is the same in both cases. A budget can never be added after creation, and removal with `null` is one-way.